**Q: We already have SSO and SCIM working for other Claude products. My understanding is that Claude Science uses the same kind of account setup, but an admin still has to switch it on first. Have I got that right?**

Yes, on both counts. Account setup for Claude Science is the same SSO and SCIM work as for any other Claude surface. The one extra step is that an admin must enable Claude Science before any user in the organization can download it or sign in. Until that happens, both the download and the sign-in are unavailable to users. Anthropic's adoption roadmap places this work in the foundation phase, ahead of the pilot, together with confirming the Team or Enterprise plan.